Six sessions of a catalog-tagging agent at an auction house are still working through photos, and Beatriz wants to clear out every session that predates this morning's repair. Her plan is to archive the whole list in one pass.

Claude Managed Agents asks for a different order after a risk detection fix. First, Beatriz interrupts the sessions that are running. Only then does she handle each session, either by updating its tools or by archiving it. This cleanup is needed because existing sessions keep the tools that they started with.

The one-pass archive also deserves a second thought. There is no way to reverse an archive, and the files in an archived session can be lost. Where a session holds lot descriptions that the auction house may want later, updating its tools is the option that avoids that risk.